The string inside a Claude streaming event is three levels deep in the Anthropic Java SDK. Working outward from the string: it is read with `textDelta.text()`, the text delta comes from `deltaEvent.delta().text()`, and the delta event comes from calling `contentBlockDelta()` on each `RawMessageStreamEvent`. A program that shows a haiku as it is written chains these calls in the reverse order.

```java
try (StreamResponse<RawMessageStreamEvent> streamResponse = client.messages().createStreaming(params)) {
    streamResponse.stream()
        .flatMap(event -> event.contentBlockDelta().stream())
        .flatMap(deltaEvent -> deltaEvent.delta().text().stream())
        .forEach(textDelta -> System.out.print(textDelta.text()));
}
```